A developer of a recipe-suggestion app is writing the access rules for a workspace on Claude Platform on AWS. The app should only get immediate replies; uploads and bulk jobs should be refused. She needs the exact JSON.

The feature-lockdown IAM policy, designed for workspaces handling Zero Data Retention (ZDR) data that must not persist server-side, has this shape:

```json
{
  "Version": "2012-10-17",
  "Statement": [
    {
      "Effect": "Deny",
      "Action": [
        "aws-external-anthropic:CreateBatchInference",
        "aws-external-anthropic:CreateFile"
      ],
      "Resource": "arn:aws:aws-external-anthropic:us-west-2:123456789012:workspace/wrkspc_01AbCdEf23GhIj"
    }
  ]
}
```

`Effect` is `Deny`, and the two actions cover batch creation and file upload. In `Resource`, she substitutes her own region, account ID and workspace ID. The region matches the one the workspace is bound to, and the `wrkspc_...` ID is the value passed in the `anthropic-workspace-id` header. She attaches the policy next to an Allow policy such as `AnthropicInferenceAccess`, because a Deny-only policy grants no permissions.